# Retrieving One Organization Invite with the Claude API

The Claude API includes an endpoint named Get Invite, which belongs to the beta organization section of the API reference. Its job is narrow: given the ID of an organization invite, it retrieves that one invite. The request uses the GET method on this route:

```
GET /v1/organizations/invites/{invite_id}
```

The braces mark a path parameter, which is a value written into the URL itself. Get Invite has exactly one, `invite_id`, a string that holds the ID of the Invite to be retrieved. A caller therefore needs to know the ID before making the request.

What comes back is a `BetaOrganizationInvite` object. The example of a successful response, with HTTP status 200, carries ten top-level fields:

- `id`
- `accepted_at`
- `created_by`
- `email`
- `expires_at`
- `invited_at`
- `rbac_group_ids`
- `role`
- `status`
- `type`

Two of these identify the object. In the example, `type` holds the string `"invite"`, which labels what kind of object was returned. The `id` field holds `invite_015gWxCN9Hfg2QhZwTK7Mdeu`, a value that begins with the prefix `invite_`. Placed into the route, that example ID produces the following path:

```
/v1/organizations/invites/invite_015gWxCN9Hfg2QhZwTK7Mdeu
```

Get Invite fits the case where an application already holds the ID of a specific invite and wants to read that invite's details, such as its `email`, `role` or `status`.